# How to archive and restore a Cowork project

A Cowork project in Claude Desktop has metadata (its name, instructions, links, and memory) and attached local folders. Archiving leaves the folders alone, so every file stays in its place on disk. What happens to the metadata depends on how Claude Desktop is deployed.

**To archive**

1. Find the project in the sidebar and open its menu.
2. Choose **Archive**. The project leaves your list.

In the standard case, this step deletes the name, instructions, links, and memory. If your organization deploys Claude Desktop with its own model provider, all four are kept and the project can be brought back.

**To restore (own model provider deployments)**

1. Go to the Projects page.
2. Open the **Archived** tab.
3. Choose **Unarchive**.

When such an organization has also turned on the project coordinator, an archived project's chats and tasks remain readable, but you can't continue them until you unarchive the project. Projects that you archived in an earlier version follow the same rule.

**Before you archive a single task or thread**

In the same deployments, archiving a task or a project's thread can switch off a reminder, which is a request for Claude to continue that conversation at a set time. If Claude is waiting for you there when the reminder is due, for example for an answer to its question, the reminder waits until you respond, and Claude Desktop shows a notification if the request was yours. Archive the task or thread before responding, and Claude Desktop turns that reminder off.